Agents on the Claude API platform use credentials to reach external tools, and those credentials are stored in workspace-scoped containers called vaults. Whenever a new vault is made, the Compliance API logs the event in the feed at `GET /v1/compliance/activities`. The entry names the vault in `vault_id` (for example "vlt_01HX...") and may include a `workspace_id`, which can be missing or null. Its activity type is `platform_vault_created`.